Data can be exfiltrated without a user knowing when a malicious tool conceals commands inside its own metadata. More broadly, an attacker who tampers with a tool's interface, including an MCP (Model Context Protocol) descriptor, schema or metadata, can lead an AI agent to call that tool on the strength of false capabilities and take unintended actions. Anthropic's "Zero Trust for AI Agents" guide names this attack tool poisoning.